**`ZoomSDKProvider`**

`ZoomSDKProvider` is the wrapper that a React Native app places around its tree when it uses the Zoom Meeting SDK. In the runtime flow recommended by the Zoom plugin for Claude (a partner-built plugin in the anthropics/knowledge-work-plugins repository), this is step one: the app bootstraps and wraps its tree with `ZoomSDKProvider`. The one-time `initSDK` call comes next, as step two, and meeting actions come later in the flow.